A prompt cache read on the Claude API happens when a request reuses a prefix, the opening part of the prompt, that was cached earlier. The read lets the model skip reprocessing that prefix. As a result, time to first token (TTFT), the wait before the first output token arrives, drops on every call that reads the cache.